Vaults in Claude Managed Agents store the credentials that Model Context Protocol (MCP) servers require. An MCP server gives an agent tools for another system, such as an issue tracker, and may need authentication. With self-hosted Claude Managed Agents, for instance, the tokens for an MCP server that uses OAuth go in a vault credential of type `mcp_oauth`.